**Which error follows an ended connection: 401 or 403?**

*I'm writing error handling for Claude Platform linked billing (beta). Once a customer's link to our app has ended, what does the Claude API return for requests that still use their access token? I'd like to match on a single status, or at least on a predictable sequence.*

Neither is available. After a connection ends, meaning the record that ties the customer's Claude organization to your user profile, each request with its token can get either a `401 authentication_error` or a `403 user_profile_billing_not_authorized`. The two come in no fixed order, so don't code for one always appearing first. Handle both. Remember too that the 401 has other causes, such as an expired token or one replaced by a refresh.